"Optimize code performance quickly," an Anthropic article from October 6, 2025, offers two ways to get started. The first is for immediate performance analysis: a developer visits Claude.ai, the web interface, pastes in slow functions, and receives complexity analysis and optimization recommendations. The second is for comprehensive optimization, which calls for installing Claude Code, the agentic terminal coding tool, with npm:

```
npm install -g @anthropic-ai/claude-code
```